**Design note: one NDA screening standard for the whole team**

*Goal.* We are adopting the approach in Claude Academy's "NDA triage at scale" use case. Claude Cowork checks each inbound NDA against our playbook; standard agreements are routed for signature, and counsel handles the exceptions only.

*Capturing our practice.* The Commercial Legal plugin includes `/cold-start-interview`, a skill that runs an interview to learn our commercial contracts practice and writes our team practice profile. We plan to use it to produce that profile.

*Adapting the review.* The plugin's `/review` skill compares a contract with a playbook, but a plugin skill is only a starting point. We can customize it with our own practices and expertise, or save work from a task as a skill of our own. This request covers either route:

```
Make what we've done in this task so far into a skill, or edit the
/review skill with my feedback.
```

A few minutes of conversation is enough, and the skill runs with our standards from then on.

*Distributing it.* Once customized, `/review` carries our playbook checklist, the jurisdictions we have approved and our escalation triggers. Sharing it with teammates means that every requester and paralegal screens NDAs the same way, and that only paper needing a lawyer goes to counsel.

*Reporting to the business.* When a business stakeholder needs the outcome of a review, we will use `/stakeholder-summary`, another Commercial Legal skill. It translates a contract review into a summary that person will actually read.